**Q: If the litigation-legal deposition-prep skill won't write an English trial witness statement for me, what use is it on one?**

Anthropic's skill has Claude help get the witness's evidence into the statement without writing that evidence. For statements covered by PD 57AC, which requires England & Wales trial witness statements to be in the witness's own words, the skill lists five tasks for Claude:

- Prepare question prompts that elicit the witness's actual recollection.
- Capture and organize what the witness says, in the witness's words.
- Generate the list of documents the witness was shown.
- Run a PD 57AC compliance checklist against a statement the witness has drafted.
- Draft the solicitor's certificate of compliance.

The skill sums up the line this way: "I don't write the evidence."